**Troubleshooting: Claude Code requests time out or streams are cut off**

Two different timers can end a model request in Claude Code, so first work out at which stage the failure happens.

**Symptom: the request fails before the response starts.** `API_TIMEOUT_MS` governs this stage. It is the time, in milliseconds, that each API request attempt has to receive its response headers. The default is 600000 (10 minutes) and the maximum is 2147483647. Raise it on slow networks or behind a proxy:

```bash
export API_TIMEOUT_MS="1200000"
claude
```

A positive value also bounds non-streaming requests: each attempt must finish within it. The value `0` removes the limit on Claude Code v2.1.305 or later, yet a non-streaming attempt in a local session still times out after 300 seconds.

**Symptom: the response starts streaming, goes quiet, and is aborted.** Raising `API_TIMEOUT_MS` won't help, because it doesn't limit how long a streaming response runs once the headers have arrived. Look at the body idle timeout, which aborts a streaming response after 5 minutes with no bytes. `API_FORCE_IDLE_TIMEOUT` overrides it: `0` turns it off and `1` keeps it on for every provider. Turning it off suits a slow gateway or a local model that pauses longer than 5 minutes between chunks.

Left unset, the idle timeout is active on every provider except three: the direct Anthropic API, Claude Platform on AWS, and Amazon Bedrock with `CLAUDE_ENABLE_BYTE_WATCHDOG_BEDROCK=1` set.

**Symptom: aborts continue after setting `API_FORCE_IDLE_TIMEOUT=0`.** Claude Code's stream watchdogs are a separate mechanism. They run independently of this variable and still abort a long silent pause.